A systems administrator keeps a spreadsheet of every tool her company uses and how long each one holds data. Her organization has set its own retention period for Claude, so she is about to copy that figure into the row for the Word sidebar that the sales team just installed.

The figure does not belong there. Claude for Word, the add-in that brings Claude into Word, does not inherit custom data retention settings that an organization might have set. Whatever period her company chose has no effect on it.

The row should record the add-in's own handling instead. Inputs and outputs are deleted on the backend within 30 days of receipt or generation, except in cases outlined in Anthropic's article "How long do you store my organization's data?". Data is also cached for a number of hours after deletion so that users can access context in recently closed documents.